**My plugin's skills load. How do I prove they make Claude's answers better?**

Loading tells you only that the plugin's parts appear. To measure quality, write eval cases for the plugin and run this command in Claude Code:

```bash
claude plugin eval
```

It grades the results and compares them against a run without the plugin, so you see what your skills add over that baseline. Don't mix it up with `claude plugin validate`, which answers a different question: whether the manifest and component files parse. A plugin can load and pass validation without improving the output, and `claude plugin eval` is the tool for measuring that improvement.